Mapping a therapeutic landscape or spotting a repositioning opportunity can begin with a plain question to Claude. "Find the mechanism of action for pembrolizumab and identify all other compounds targeting the same protein" starts from one drug, while "What are all the approved drugs for treating hypertension? Show their mechanisms of action" starts from a disease. Prompts of this kind serve drug repurposing and competitive intelligence, which Claude supports through the ChEMBL connector.